A retro-computing hobbyist connects an agent to an emulator whose capture hook yields one low-resolution frame and nothing sharper. His logs fill with requests for close-ups, each answered with a failure message.

Those requests occur because all members of the computer use toolset on the Claude API are on by default, `zoom` included. When an environment can't produce zoom images, the right step is to withhold that member through `configs`, the toolset's per-member settings, instead of leaving it enabled and returning errors. His `tools` entry for Claude Opus 5.5 becomes:

```json
{
  "type": "computer_toolset_20260801",
  "configs": { "zoom": { "enabled": false } }
}
```

Members left out of `configs` keep their defaults. Should Claude call a member that is withheld or that the application never implemented, the application answers that block with a `tool_result` carrying `is_error: true`.